**Runbook: from a finished model × effort walk to a reportable number**

Use this runbook in an eval-driven search that lowers the cost of a Claude-powered app at equal or better quality. It begins when the model × effort walk has ended. A "cell" is one pairing of a model with an effort level, and the "incumbent" is the configuration currently in the lead. The three remaining steps run in this order.

**Step 3: hillclimb the prompt.** Hold the chosen model fixed and iterate on the prompt against the eval. The model has to be frozen before this step, because prompt wins do not transfer between models. Gains of +30 and +15 points measured on two model families each held only for their own model, so a climb run before the freeze is wasted.

**Step 4: re-probe one cell down-left.** With the new prompt, test a single cheaper cell: one effort notch lower, or one model tier lower at the effort that just passed.

- If the cell passes under the incumbent's cost, it becomes the configuration to confirm.
- Otherwise the incumbent stands.
- In either case, stop at one cell and leave the search closed.

**Step 5: run the registered joint confirm.** Before the run fires, register three adoption gates: a quality band (held-out score within a named band of the incumbent), a cost margin (strictly cheaper beyond a registered margin) and a mechanism (the predicted cause of the saving shows up in the measurements). Then re-sample effort around the chosen point at n>=3 on the full (model, prompt, effort) configuration, using held-out cases if any exist.

**Report** the Step 5 result as the headline number.